**Starting an agent's work in one request**

Aiko's job scheduler at a logistics firm launches agent work every night. Her script makes two calls each time: one to create a session and one to post the task as a `user.message`. She would like a single request that does both.

Claude Managed Agents supports this through `initial_events` on `sessions.create`. Without it, the two-call sequence is how a session starts. With a non-empty list, the agent loop starts in the same call that creates the session, so the returned session is already moving toward `running`.

```python
session = client.beta.sessions.create(
    agent=agent.id,
    environment_id=env.id,
    initial_events=[
        {
            "type": "user.message",
            "content": [{"type": "text", "text": "Summarize today's delayed shipments."}],
        }
    ],
    betas=["managed-agents-2026-04-01"],
)
```

The feature is part of the `managed-agents-2026-04-01` beta, and the Python SDK call needs `anthropic>=0.118.0`. Aiko can then drop the separate post from her script.